**Q: Is Claude's prompt caching still beta on Bedrock or Foundry, or something only Anthropic's own API has?**

Neither is the case. Prompt caching, the feature that lets requests reuse a cached prompt prefix to cut cost and latency, has stable status on all of these platforms:

- Claude API
- Amazon Bedrock
- Amazon Bedrock (bedrock-runtime)
- Claude Platform on AWS
- Claude Models on Google Cloud (Anthropic managed)
- Claude Models on Google Cloud (Google managed)
- Microsoft Foundry

That covers both Amazon Bedrock variants and both ways of running Claude models on Google Cloud, whether Anthropic or Google manages the deployment. Microsoft Foundry and Claude Platform on AWS carry the same stable status as the Claude API itself.